**Q: New to this. I added one plugin to our marketplace repo as a git submodule so it stays in its own repo. Now it isn't listed in Claude Desktop. Did I break something?**

The submodule is the problem. Claude Desktop on 3P doesn't fetch git submodules, so a plugin whose folder is a submodule is missing from the **Plugins** page. The page shows "Some plugin files couldn’t load", and it can also show "1 configured marketplace couldn’t load".

To fix it, replace the submodule with the plugin's files, committed as regular files in the marketplace repository. If your marketplace entry's `ref` pins a commit, update `ref` as well, so that it points at a commit that contains those files.